**Q: Code review question: a teammate appends every response to `history`, then lets the next request discover whether the message thread survived. We use an output schema. Anything to flag?**

Flag the schema-failure path. In a hand-written loop on Messages API message threads (beta, header `message-threads-2026-08-12`) that uses a schema or strict tools, a response can end with `stop_reason: "schema_enforcement_failed"`, or a stream can deliver an `error` event. The API might not store that response.

The loop should react at once and not wait for a 404 on the next continue request. Keep the failed response out of `history`, your local copy of the conversation, and send a new request with `"thread": {"type": "create"}` built without it. Appending it first would put the failed output into the conversation you replay.